**Pointing a Gemfile at the Ruby SDK repository**

An application that should depend on repository code has a choice between a `path:` entry and a `git:` entry in its `Gemfile`. With `path:`, you first clone a copy to disk and then reference it:

```bash
$ git clone -- 'https://github.com/anthropics/anthropic-sdk-ruby' '<path-to-repo>'
```

```ruby
gem "anthropic", path: "<path-to-repo>"
```

With `git:`, the entry names the GitHub URL directly:

```ruby
gem "anthropic", git: "https://github.com/anthropics/anthropic-sdk-ruby"
```

Both are the documented ways of using the Anthropic SDK for Ruby from source.